**Literal text or empty string: unfilled placeholders in Claude Code skills**

Invoke a Claude Code skill with too few arguments, and an unfilled placeholder ends up one of two ways. It may vanish into an empty string and still be counted as having received an argument, which is the behavior of a named placeholder such as `$issue`. Or it may remain exactly as written and not be counted, which is what happens to an indexed placeholder such as `$1`.